**Q: We run a tutoring bot with very long cached conversations. Sometimes a student hits a tough proof on turn 40, and I want Claude to try harder from there on. Which Claude API feature covers that?**

Per-message effort does, in beta on select models such as Claude Opus 5.6 and Claude Sonnet 5.6. You append a message with `role: "system"` that carries the new effort level, and Claude applies that level to later turns. It works in both directions, so you can raise effort for the proof and lower it again afterward. The request's top-level effort value is never edited, which means the prefix you cached over 40 turns still matches. Requests need the `mid-conversation-output-config-2026-07-01` beta header.